**Inside or outside the virtual machine in Claude for Government**

A reviewer mapping Claude Desktop's runtime on Claude for Government needs to separate two locations. Shell commands and model-written code from Chat and Cowork execute in a local virtual machine. Fetching from the web and working through Claude's built-in file tools happen elsewhere, in the desktop application on the user's device. The application, not the virtual machine, also hosts the agent loop and the connector client.